An ethics committee member reviewing several protocols in one week wished they all followed the same order. The template FDA-Clinical-Protocol-Template.md, used by the clinical-trial-protocol skill in Anthropic's anthropics/healthcare repository, sets one, and notes that a common structure facilitates review by oversight entities.

Its table of contents opens with an unnumbered Statement of Compliance. The numbered sections then run: 1 Protocol Summary, 2 Introduction, 3 Objectives and Endpoints, 4 Study Design, 5 Study Population, 6 Study Intervention, 7 Study Intervention Discontinuation and Participant Discontinuation/Withdrawal, 8 Study Assessments and Procedures, and 9 Statistical Considerations. Sections 10 (Supporting Documentation and Operational Considerations) and 11 (References) close it.

Authors are told to incorporate every section in this same order. A section that does not apply to a trial is still included and marked as not applicable.